**Q: I'm setting up our practice profile for the commercial-legal plugin in claude-for-legal. What should I record about liability caps? Right now we have one line for it.**

Record four separate positions. The vendor-agreement-review skill in Anthropic's claude-for-legal repository expects the practice profile, which holds the team's playbook, to cover the direct cap (as a multiple of fees), indirect damages (excluded, capped or uncapped), the carveout list (what is acceptable above the cap) and the cap base (which definition you will accept). If the playbook has only one "standard position" field, as yours does, the skill tells Claude to add this note to the review:

> "Your playbook has a single cap position — consider splitting into direct/indirect/carveouts/base for more precise review."